The `line` field appears on each model in the Claude Models API response and names the model line that the model belongs to. Claude Opus 4.5 and Claude Opus 4.6, for instance, both report `opus`. A model outside every line has `line` set to `null`. The field is meant for grouping models, as in a model picker, and code should read it instead of working out the line from the model's `id`. Anthropic might add more lines, so the set of values is not fixed.